Two products at one studio have conversations that run for hours. A trip planner only needs the gist of earlier discussion, while an interactive fiction game must remember the player's last lines exactly. The developer asks whether automatic summarizing forces both into the same behavior.

It does not. Threshold compaction, a beta feature of the Claude Messages API enabled with the `compact-2026-01-12` header and a `compact_20260112` edit, writes a summary into a `compaction` block when input tokens reach a trigger. A conversation can go on from there in two ways.

The first is to continue from the summary alone: append each full response, `compaction` blocks included, to the message list. That suits the trip planner. The second keeps recent turns word for word: set `"pause_after_compaction": True` in the edit, then reinsert those turns after the `compaction` block. That suits the game.